**Case study: a team's first month as seen in Claude Enterprise audit logs**

A manager invites three designers to a Claude Enterprise organization and sets up a shared project. Afterward, an Owner's audit log export tells the story through event names.

**Week 1, invitations.** Three `org_user_invite_sent` events open the sequence. One designer joins, producing `org_user_invite_accepted` with the `invited_role`. Another declines, which logs `org_user_invite_rejected`, also with `invited_role`. The third doesn't respond, so the invite goes out again as `org_user_invite_re_sent`, whose event info holds `invited_email_address`, `invited_role` and `invite_uuid`.

**Week 2, the project.** `project_created` appears on a `chat_project` entity, followed by `project_renamed`. When the manager changes who can see the project, `project_visibility_changed` records the new setting in `updated_privacy`.

**Week 3, the knowledge base.** Each document added logs `project_document_created`, and removing an outdated brief logs `project_document_deleted`. These two events affect the `chat_project_document` entity, not the project entity.

**Week 4, cleanup.** The unanswered invite is withdrawn, and `org_user_invite_deleted` lists its `invited_email_address` and `invited_role`. A departing employee is removed with `org_user_deleted`, and a scratch project ends in `project_deleted`.

**What the export didn't show.** One designer also built a project on the new version of projects, which is in beta. It is absent from the file, because audit log exports exclude the new version and changes to its setting. To see it, the organization turns to the Compliance API activity feed, where new-version projects are recorded under the same events as classic ones.